**Beginner question: do I register some special kind of "search tool" so Claude can query my knowledge base and cite what comes back?**

You define your own custom tool, with a `name`, a `description` and an `input_schema`. The citing comes from what you send back, namely `search_result` blocks with citations enabled. In the Python SDK the definition looks like this:

```python
knowledge_base_tool = {
    "name": "search_knowledge_base",
    "description": "Search the company knowledge base for information",
    "input_schema": {
        "type": "object",
        "properties": {"query": {"type": "string", "description": "The search query"}},
        "required": ["query"],
    },
}
```

Pass it to the Messages API through `client.messages.create` with `tools=[knowledge_base_tool]`. The schema declares one required string, `query`. When Claude calls the tool, your own code runs the search with that query and returns the `search_result` blocks in a tool result.